Standing on the warehouse floor, Joanna, an operations manager whose company has an Enterprise plan, wants Claude to work on a spreadsheet saved on her desk computer. She has only her phone with her.

Cowork in the cloud covers this. When she starts a Cowork task in Claude Mobile, she can choose her computer under "Devices," and Claude asks before using a folder.

Some conditions apply. The computer must be awake with Claude Desktop open. On Team and Enterprise plans, Computer access (also called Remote control) must also be turned on for the organization, so Joanna should confirm that it is on for hers. Organizations with the HIPAA configuration applied can't use Cowork in the cloud. Cowork is one place to work after the retirement of Dispatch, a limited beta feature, though it doesn't match Dispatch feature for feature.